**Q: Is there something in Claude Code that will search models and effort settings against my eval automatically?**

Yes. The claude-api skill has a command for it:

```
/claude-api hillclimb
```

It runs an iterative search over cost and performance across models and effort levels, effort being the setting for how hard Claude works. You supply an evaluation, and Claude splits it into a train set and a test set. It then proposes updates to your application that aim to reduce cost while maintaining baseline performance, and it reads the failing train cases to guide the search and fix what it finds. The final configuration is scored on the held-out test set.